CLAUDE.md files in Claude Code need upkeep as the codebase and the models change. One practice is to review CLAUDE.md edits in pull requests like any other documentation change, so conventions track the code. Another is to revisit the files after major model releases. Instructions that worked around an older model's limitation may become overhead once a newer model handles the case on its own. A rule that forces single-file refactors, for example, can be deleted once the limitation is gone.